What should the old prompt score against itself? A developer at an amateur-football site hits this question while comparing Claude-written match recaps. A judge picks between each new recap and the saved baseline recap, and the runner records a `win` value. For the baseline's own rows no comparison happens, so his script omits the field, and the eval report breaks.

The report breaks because the primary metric is missing on the reference variant, the version that the others are compared against. In a pairwise eval of a Claude app, the baseline rows should carry the comparative metric at its neutral value, such as `win = 0.5`.

```python
for row in baseline_rows:
    row["win"] = 0.5  # neutral value on the reference variant
```

Rows for the new prompts keep the values that come from the judge's verdicts.